Overreach, hijacking and misuse are the three things that anyone granting an AI agent real access has to plan for, according to Anthropic. The company gave this list of three in the description of a webinar with John Lopus and Liam Plambeck, scheduled for January 20, 2027, under the title "How Anthropic secures its agents."